A programmatic `tool_use` block is what the Claude API returns when Claude's code, running in the code execution container, calls one of your tools. It has the fields `id`, `name` and `input`, plus a `caller` object. Within `caller`, `type` names a code execution version and `tool_id` holds the ID of the `server_tool_use` block for the code execution call that issued the request. Programmatic tool calling requires `code_execution_20260120` or later.

```json
{
  "type": "tool_use",
  "id": "toolu_abc123",
  "name": "query_database",
  "input": { "sql": "<sql>" },
  "caller": {
    "type": "code_execution_20260120",
    "tool_id": "srvtoolu_xyz789"
  }
}
```